**Who writes which field of a Claude API user profile**

A user profile is the record that lets Anthropic tell one end customer's API traffic apart from yours and from your other customers' traffic. You supply some of its fields, and the rest come back filled in.

*Fields you send.* This Python SDK call registers a company that buys API access from you, which is why `access_type` is `passthrough`. For a customer who uses your product (an `application` profile), omit `access_type`.

```python
client = anthropic.Anthropic()

profile = client.user_profiles.create(
    access_type="passthrough",
    external_user_details={"reference_id": "cust-8f2a1c", "country": "US"},
)

print(profile.id)
```

The returned object echoes `access_type` and `external_user_details`. It also has `name` and `metadata`, which are `null` and `{}` after this call.

*Fields that describe the record.* `type` is `"user_profile"`, `id` begins with `uprof_`, and `created_at` and `updated_at` are timestamps. Save the `id` on your customer record, so that every service instance reads the same value and none creates its own profile.

*Fields Anthropic sets.* Keep these three out of the create request:

| Field | Meaning |
| --- | --- |
| `programs` | The customer's status in each Anthropic program that the API reports, such as the Cyber Verification Program. Attribution doesn't use it. |
| `enforcement_status` | With `enforcement_actions`, shows restrictions or bans that Anthropic has open on the profile. An example value is `"unrestricted"`. |
| `enforcement_actions` | An empty list, `[]`, in the response to this example. |

*A field that lives elsewhere.* The profile's `metadata` isn't where you name the employee behind a request. A company's profile represents the company as a whole. To identify one person there, set the optional `metadata.user_id` in the Messages request's own `metadata` object.